A theater's lighting tool models its agent as a simple state machine: once the agent asks for input, everything is frozen until every question has an answer. During a rehearsal, the agent resumed with two of three cue approvals still pending, and the tool logged an illegal transition.

That transition is legal in a Claude Managed Agents (beta) session with async tools, a setting that lets the agent keep working while its tool calls run. A thread that is idle at `requires_action` can go `running` after only some of the client's answers. It can also do so with no input from the client at all.

The state machine needs to allow `running` to follow `requires_action` at any point, with calls still open. The tool should answer each call without waiting for more, and remember that a call waiting on it doesn't stop the agent's other work.